`resolveSettings()` is a helper in the Agent SDK. It reads `.claude/settings.local.json`, the personal per-project Claude Code settings file, from the starting directory. Claude Code itself behaves differently in a common case: started in a subdirectory of a git repository, it generally reads and writes that file at the repository root, with exceptions such as Windows or a repository root that is your home directory.